**Q: Few-shot prompting has served me well on text tasks. Does it reliably carry over to images with Claude?**

It carries over, though not reliably. Few-shot prompting means adding solved examples to the prompt before the real question. According to the Claude Cookbook notebook "Best practices for using vision with Claude" (May 8, 2024), examples improve accuracy on visual tasks too, with the caveat that few-shot prompting with images doesn't always work and is worth trying on your own use case.

The notebook, whose Python code calls `claude-opus-5-5`, supplies examples as earlier conversation turns: a user turn with a speedometer image and "What speed am I going?", then an assistant turn such as "You are going 70 miles per hour." After two such pairs, Claude correctly read a third speedometer as 140 miles per hour.